An IT administrator at a logistics company needs a copy of one particular release of an internal Claude plugin, identical to what was stored, to compare it with the release now in use. The company is a Claude Enterprise organization, so Anthropic's Plugins API fits. Its Download Plugin Version Archive endpoint, part of the beta organization API, returns the `.zip` archive of a single Plugin Version exactly as stored:

```
GET /v1/organizations/plugins/{plugin_id}/versions/{version}/content
```

She puts the Plugin's ID in `{plugin_id}` and the Plugin Version's ID in `{version}`. She authenticates with an Admin API key that has the `read:plugins` or `read:org_audit` scope. A Compliance Access Key with `read:compliance_org_data` also works while the Compliance API is enabled. One call fetches one version, so comparing two releases takes two requests.